**Auditing marks from Go, Java or another SDK**

Code that audits which customers are marked as eligible for Enterprise Frontier Safeguards (EFS) should accept marks of type `unspecified`. The Claude Console might produce that type, and the mark counts. Retrieve each user profile with the `platform-efs-attestation-2026-11-05` beta, which a reliable answer depends on. Then read `PolicyAttestations` in Go or C#, or `policyAttestations` in Java or PHP. These are the language-specific names for `policy_attestations`.